**Q: I assumed Claude Code asks before it opens each file, but it read several in my project without a single prompt. Is that a bug?**

That's the expected behavior. Claude Code reads what you give it access to, and reading files inside your working directory doesn't trigger a permission prompt. The prompts gate three other things: edits, shell commands, and anything outside the working directory. So if Claude Code looks through source files in your repo to understand a function, you won't be interrupted. Changing one of those files, running a test command, or reaching a file in a different folder outside that directory falls under the permission prompts. More detail is at code.claude.com/docs/en/permission-modes.